Where does the structured output format go after an upgrade from Claude Haiku 4.5 or Claude Sonnet 4.5 to Claude Sonnet 5.6? It goes in `output_config.format`, whose name varies by SDK language:

- Ruby: `output_config.format_`
- Java and PHP: `outputConfig.format`
- C# and Go: `OutputConfig.Format`

The value to move there comes from the older parameter, `output_format`. That parameter is deprecated, and Claude Sonnet 5.6 returns a 400 error for it if the request lacks the `structured-outputs-2025-11-13` beta header.